**Question from a team lead:** We'd like Claude's Google calls through Claude Tag to run as a particular Workspace account instead of the service account. Can I arrange it alone, or does someone else need to be involved?

**Answer:** It takes a step from you and one from a Google Workspace administrator. Your part is the optional `subject` field in the `gcp_service_account_key` credential: put the Workspace user's email address there, and Claude acts as that user. The administrator's part is granting the service account domain-wide delegation, which `subject` depends on. Leave `subject` unset and Claude keeps acting as the service account itself. Bundle credentials like this one are managed with the Claude Tag API, a beta feature offered only to Claude Enterprise organizations.